**`drop_block_probe.py` just warned me about a credential in my capture file. Doesn't it need one in there?**

It doesn't authenticate from the capture. This probe, which replays recorded Claude API requests to test preserved thinking (the check of replayed `thinking` blocks on models like Claude Haiku 5.5), reads two things from a capture: the request body and the `anthropic-beta` header. It warns when a capture carries a credential.

The probe authenticates against `/v1/messages` with `ANTHROPIC_API_KEY` or `ANTHROPIC_AUTH_TOKEN`; when both variables are set, only the token is sent. Captures should never include `x-api-key` or `Authorization`. An MCP `authorization_token` in the body is the exception that stays, since it is replayed as originally sent: make it test-scoped and rotate it afterwards.